**A workspace key that stopped when its creator was removed**

Workspace API keys on Claude Platform generally carry on working after a user leaves the organization, so a key that failed right after its creator's removal calls for a look at which workspace it lives in. One workspace ties every key to the member who made it and ends the key when that member is removed from the organization. That is the Claude Code workspace.